**The beta header `experimental-claude-tag-2026-10-21`**

`experimental-claude-tag-2026-10-21` is the beta header value for the Claude Tag API, the interface that reads and changes Claude's settings for Slack channels and workspaces. The API is in beta, and only Claude Enterprise organizations can use it. Both conditions cover the whole API, including operations such as Set Up Slack Channel, Update Slack Channel and Update Slack Workspace.